# Worked example: counting shared Markdown artifacts from two products

An administrator wants to see artifact creation for 1 September 2026, limited to shared Markdown artifacts made in either Claude Code or Cowork. The Claude API's beta Get Artifact Activity endpoint, `GET /v1/organizations/analytics/artifacts`, answers this through its `filter[]` parameter.

Each filter is written as `dimension:value`, and a request may carry up to 100 of them. Five dimensions are supported here: `artifact_type`, `is_shared`, `product`, `rbac_group_id` and `user_id`. Any other dimension produces a 400 error.

The question translates into three dimensions:

- Markdown becomes `artifact_type:text/markdown`. This dimension takes a canonical artifact MIME type or the value `other`.
- Shared becomes `is_shared:true`. The only alternative value is `false`.
- The two products become `product:claude_code` and `product:cowork`. The `product` values are the surfaces that create artifacts: `chat_cowork_unified`, `chat`, `claude_code` and `cowork`. The first is accepted only where Chat and Cowork unified is available.

```bash
curl -G https://api.anthropic.com/v1/organizations/analytics/artifacts \
    -H 'anthropic-version: 2026-10-21' \
    -H "Authorization: Bearer $ANTHROPIC_API_KEY" \
    -d 'date=2026-09-01' \
    -d 'filter[]=artifact_type:text/markdown' \
    -d 'filter[]=is_shared:true' \
    -d 'filter[]=product:claude_code' \
    -d 'filter[]=product:cowork'
```

Repeated filters on one dimension combine with OR, while filters on different dimensions combine with AND. The request therefore reads as Markdown AND shared AND (Claude Code OR Cowork).

To restrict the same question to one member, the administrator adds a `user_id` filter. Its value is the tagged user id, which begins with `user_`, in the form that responses emit.